**Q: We've got two Zoom Video SDK sessions running at once, and I was planning to use the command channel to pass messages from a bot in one to a bot in the other. That should work, shouldn't it?**

A: It won't. The command channel, the Video SDK's feature for exchanging custom data between participants, is session-scoped. According to the Zoom plugin's Linux command channel example, it works only between participants in the same session and does not span different sessions. Your two bots could exchange commands only if both were in one session. The channel's lifetime follows the session too: it connects automatically when a participant calls `joinSession()` and disconnects when that participant leaves.